On a native Windows machine, a game-tools programmer named Tomas installed GitHub's command-line tool a few minutes ago. His coding session, still open in the same editor, keeps saying that it can't locate the tool when he tries to open a pull request.

The message is `Claude Code can't find GitHub CLI (gh)`. It comes from `/ship`, which opens a pull request, or from `/steward`, which has Claude keep working on one that's already open. Both Claude Code commands reach GitHub through the GitHub CLI, `gh`. On native Windows, the steps are:

1. Install the GitHub CLI if it isn't installed yet.
2. Quit Claude Code and also the terminal, editor, or app that it runs in.
3. Open a new terminal and run `gh auth login`.
4. Start Claude Code and run `/ship` or `/steward` again.

For Tomas, step 2 means closing the editor as well.